**Q: I want to build something on top of the MCP Registry. Is it stable yet, and where do I complain when it breaks?**

The MCP Registry, where publishers list Model Context Protocol (MCP) servers, is currently in preview. Until it reaches general availability, two kinds of disruption may occur: breaking changes and data resets. Build with both in mind, because behavior you depend on today could change and stored Registry data could be reset.

Problems go to GitHub. Report any issue you run into at https://github.com/modelcontextprotocol/registry/issues, the issue tracker for the `modelcontextprotocol/registry` repository.